The `Background work is running` dialog appears in Claude Code when you exit a session while some kinds of background work, such as subagents or workflows, are still running. It warns that the work stops. Choosing `Move to background and exit` backgrounds the session the same way the `/background` command does and returns you to your shell. That option isn't shown when agent view, the research preview screen for background sessions, is turned off.